# Annotated pattern: a switch that turns titles on and off in Python

A reusable client library should treat the titles display value and its beta header as a pair, because some callers must send neither. Thinking titles are beta status lines streamed while Claude reasons. This sample uses the Anthropic Python SDK against the Claude API with Claude Opus 5.6.

```python
client = anthropic.Anthropic()

def thinking_options(use_titles):
    if use_titles:
        return {
            "betas": ["thinking-display-titles-2026-12-01"],
            "thinking": {"type": "adaptive", "display": "titles"},
        }
    return {"thinking": {"type": "adaptive", "display": "omitted"}}

with client.beta.messages.stream(
    model="claude-opus-5-6",
    max_tokens=16000,
    messages=[{"role": "user", "content": "Plan a warehouse inventory audit."}],
    **thinking_options(True),
) as stream:
    for event in stream:
        if event.type == "thinking" and event.thinking:
            print(event.thinking, end="", flush=True)
```

**The "on" branch.** The Messages API returns titles when the call streams, `thinking.display` equals `"titles"` and the beta header is present. The helper supplies the last two, and `client.beta.messages.stream` supplies the first.

**The "off" branch.** It removes the header along with the display value. Two situations call for that:

- The organization is HIPAA-enabled. Titles have no HIPAA eligibility, and the presence of the header alone makes the request fail with a 400 error.
- The same logic is applied to Amazon Bedrock's `bedrock-runtime` endpoint and the model refuses the header. Claude Opus 4.6, Claude Opus 4.5, Claude Sonnet 4.6 and Claude Haiku 4.5 have beta support there, but Claude 4.6 and earlier models might return a 400 error for the header.

**Models without that endpoint caveat.** On `bedrock-runtime`, the beta carries no header-rejection warning for Claude Haiku 5.5, for Claude Sonnet 5, 5.5 and 5.6, or for Claude Opus 4.7, 4.8, 5, 5.5 and 5.6.